A pricing analyst at an airline has a computation that has outgrown a single machine. Her Domino platform can spread work over a cluster, but three frameworks are on offer and she has never picked between them or set one up.

The domino-distributed-computing component of the Domino Data Lab plugin for Claude deals with distributed computing frameworks in Domino, including Apache Spark, Ray, and Dask clusters. It covers choosing between frameworks, which is her first question. It also covers cluster configuration and on-demand clusters, which concern the setup, and PySpark usage, which matters if she settles on Spark. To use it, she adds the Domino Data Lab plugin from its Claude marketplace page, claude.com/marketplace/plugins/dominodatalab, with "Add to Claude".